**Could the model have memorized the fix?**

The lead of a game-studio tools team wants a coding agent for long, multi-step changes. She distrusts coding scores because the tasks are posted openly and a model could be repeating something it once read.

Anthropic's cost-optimization measurements for Claude Platform use SWE-bench Pro, from Scale AI's 2025 paper "SWE-Bench Pro: Can AI Agents Solve Long-Horizon Software Engineering Tasks?" The benchmark is public, and models can reproduce parts of its tasks from training, so Anthropic ran a check for recall. A model judge found strong signs of recall on some problems, and Anthropic recounted its cost and score comparisons on the subset without them.

Anthropic selected a 482-problem subset for compatibility with its evaluation harness, so the scores are not comparable to the public leaderboard. She can use the comparisons to shortlist models and effort levels, then confirm the choice on the studio's own codebase.